**Q: I admin one of our company's Claude organizations. I heard that enrolling in centralized management merges everything into one big org and I lose my settings. True?**

No. Enrolling in centralized management (in beta on Claude Enterprise plans) doesn't merge the child organizations, which are the individual Claude organizations under your company's parent organization. Each stays separate, with a hard data boundary, and keeps its own users, roles and projects.

As a child organization admin, you still control everything inside your organization: users, roles, organization settings, and organization-level security controls such as IP allowlisting and session duration. What you can't do is see or change parent-level settings, such as SSO enforcement. Those are handled by parent organization owners and admins in the console at admin.claude.com.